An IT manager at a logistics firm hears that Claude can split a job into parallel threads from a single conversation, and his dispatch analysts want it. His company uses Claude through Amazon Bedrock, and he wonders whether he can offer it to them.

The feature is the new version of Claude projects, in public beta on Team and Enterprise plans, and it isn't available to organizations that use Claude through a third-party provider such as Amazon Bedrock. Other excluded organizations include those that:

- have enabled HIPAA
- use zero data retention (ZDR), including ZDR for Claude Code
- use customer-managed encryption keys (CMEK)
- have some custom data retention settings

Because his firm reaches Claude through Bedrock, he should tell the analysts that the new projects aren't available to them.